**Our LLM gateway for Claude Desktop talks to Amazon Bedrock through the Converse API. Will the model provider's Auto mode review work over that?**

No. In Auto mode, a safety check reviews Claude's actions and blocks the ones it judges risky, and on a Claude Desktop gateway deployment the model provider behind the gateway does that review by default. The Converse API doesn't pass this review through. A gateway that forwards to Amazon Bedrock has two options. It can send requests in the InvokeModel format, where it also has to put the request's `dangerous-tool-use` beta value (`dangerous-tool-use-2026-09-03` or `dangerous-tool-use-2026-10-15`) in the `anthropic_beta` body field. Or it can send requests to an endpoint that implements the Anthropic Messages API, such as Amazon Bedrock Mantle.